A recipe app asks Claude for two things: a final answer that its code can parse, and tool calls whose arguments always fit the pantry lookup function. The developer has started keeping two lists of schema rules, one for each job.

One list is enough. Structured outputs on Claude Platform accept standard JSON Schema with some limitations, and those limitations are shared by JSON outputs (a reply that follows a schema) and strict tool use (`strict: true` on a tool). Both run through the same grammar pipeline. A keyword such as `oneOf` returns a 400 error in the recipe schema and in the pantry tool's schema alike.

The model version is worth checking, because some rules and limits differ on Claude 5.5 and earlier models.